**Checklist to clear before replaying captured conversations against the Claude API**

Use this list before running `drop_block_probe.py`, the Python script from Anthropic's preserved-thinking migration workflow. It resends recorded requests to reveal where a harness edited earlier turns and so invalidated `thinking` blocks. The check exists on Claude Fable 5.2 and 5.1, Claude Mythos 5.2 and 5.1, Opus 5.5+, Sonnet 5.5+ and Claude Haiku 5.5.

1. **The key matches the capture's organization.** Traffic replayed under another organization's key gets no diagnosis, and the run says nothing about the harness. A dedicated key or workspace inside the capturing organization is the best choice.
2. **The capture validates.** Add `--dry-run` to have it checked and the plan printed with no traffic. The script transmits only when `--yes` is present; without that flag it shows the plan and halts.
3. **Tool side effects are understood.** The application's own tools stay idle, since their results are already recorded. Server-side tools (web search, code execution, MCP connectors) would execute again on the API side if the model called them. The script blocks all calls by putting `tool_choice` at `none` wherever tools are declared.
4. **The free pass has run.** The token-counting endpoint costs nothing, samples nothing and applies the same check, returning a 400 at each break in `error` mode.
5. **The budget is approved.** Each `/v1/messages` replay is billed. Multiply the number of requests by their input size at freshly fetched rates, and get one approval covering the whole measurement effort.
6. **The first paid run has a ceiling.** Set `--max-requests` or `--max-conversations`.

Items 2 and 4 correspond to these commands:

```text
python3 shared/preserved-thinking-migration/drop_block_probe.py captures/ --dry-run
python3 shared/preserved-thinking-migration/drop_block_probe.py captures/ --yes --count-tokens --mode error
```